**Where do memories actually show up inside the Managed Agents container, and can the agent search them?**

Every memory store attached to a Claude Managed Agents session appears as a directory at `/mnt/memory/<store-name>/`. On cloud sandboxes that directory is a FUSE mount. On self-hosted sandboxes the path is the same, but it holds a synced local copy.

Searching works as it does for any other folder: the agent can use `glob` to find files and `grep` to look through their contents. The standard file tools (`bash`, `read`, `write`, `edit`, `glob`, `grep`) are the whole interface, since there are no dedicated memory tools. Memory stores, which keep small text documents across sessions, are in public beta.